**Q: Why do grades 6–8 science lessons from `k12-lesson-plan-creation` have kids write an explanation before they've investigated anything?**

Students come back to that writing at the end of the lesson. In the Launch Phenomenon, Anthropic's skill has the teacher present a specific, complex observable event, post the unit driving question and connect the event to the unit storyline. Students write a brief initial explanation before the investigation begins. In the closing 5-minute Formative Check, they compare that opening quick-write with their revised explanation and answer two questions: "What changed in your thinking? What specific evidence caused that change?"